**My Claude Code sessions message each other, but incoming messages show up as one collapsed line. And on my other machine I can't easily tell who sent them. Has this gotten better?**

Both points were improved in Claude Code 2.1.228 on August 11, 2026. Cross-session messages, the ones Claude Code sessions send each other with `SendMessage`, began displaying the sender and the body inline rather than as a collapsed line.

For your second machine, messages sent to Remote Control sessions on other machines started showing your Remote Control session name as the sender. If you still get the collapsed line, run `claude --version` on your machines and update any that are older than 2.1.228.